# Test plan for a Claude Enterprise Analytics API client

These cases cover edge behavior that a client of the Claude Enterprise Analytics API should handle. Classic projects bundle chats and have `claude_proj_` IDs. Projects in the new projects experience have `chan_` IDs.

| # | Input | Expected API behavior |
| --- | --- | --- |
| 1 | An engagement or adoption request for a date that is not ready | 400 error that names the most recent available day |
| 2 | User activity filtered by a `chan_` ID | 400 error, because this filter takes classic project IDs only |
| 3 | `/v1/organizations/analytics/projects` with a `project_id` filter | Only `chan_` IDs are accepted; query parameters otherwise match the classic project usage endpoint |
| 4 | Any row from that endpoint | `distinct_session_count` in place of `distinct_conversation_count` |
| 5 | A deleted project on that endpoint | `project_status` and `project_name` both `null` |
| 6 | A private or unnamed project on that endpoint | `project_name` is `null` |
| 7 | A product the organization never uses, such as Office Agent | The metric object is present with zero counts |
| 8 | A deployment without Chat and Cowork unified | Its fields are absent from the response |
| 9 | User activity filtered by a classic project | `distinct_skills_used_count` in `chat_metrics` is `null` |

Cases 1 and 2 share a status code, so the client must inspect the error before deciding to retry. For case 5, remember that the non-null statuses are `active` and `archived`. In case 9, `null` means the value is not available and should not be stored as zero.

Add one more assertion for project-filtered user activity. A day's project activity sits in `chat_cowork_unified_metrics.chat` if the user sent a chat message in Chat and Cowork unified that day, and in `chat_metrics` otherwise, never in both.